**Getting access before planning the rollout**

A small team making scheduling software for veterinary clinics wants to run its appointment agent on a server it operates itself. The lead developer goes looking for setup instructions and finds a notice about access. She can't tell whom to ask.

The product she wants is self-hosted Claude Managed Agents, and access to it is requested through your Anthropic account team. Contacting that team is her first step.

One check can save the request. If she belongs to a Claude Console organization that has already been given access, she can sign in to the Claude Console at https://platform.claude.com, switch to that organization, and reload the documentation page she was reading. If none of her organizations has access, the Anthropic account team is the route.